**Where a `glpat-` token goes in Claude Tag**

An admin who has just created a token in GitLab for Claude Tag will have a string that begins with `glpat-`. That string is pasted into the GitLab connector form, reached from Organization settings > Claude Tag > Claude's connectors. Personal, project and group access tokens all share one destination in that form, the field labeled "Claude's personal access token".